An events company used to pick conference names for its Claude projects from a fixed list. An owner then allowed free text. The developer of the planning dashboard now sees two oddities: the old list no longer comes back from the API, and the name of one retired conference is still refused.

Both are expected for project tags in the Claude Admin API (beta, header `ce-project-tags-2026-10-09`). A tag key is set to **Predefined values only** or **Any value**, and an organization owner switches it in claude.ai. A tag key that was switched to any value keeps its list, but the API doesn't return that list. Values that are archived on the list stay refused.

The dashboard therefore can't fill a dropdown from the API's list for this key. It should also handle a refusal when someone types an archived name, which an owner can restore from the tags page.